**`"ref"` and `"coordinate"` targets side by side**

The `"ref"` and `"coordinate"` target types are the two ways the browser use tool (`browser_toolset_20260801`) on the Claude API points at something on a webpage. The first names an element by a reference that `read_page` or `find` returned, and the second gives a pixel position in the viewport. A supported model such as `claude-opus-5-5` uses both and switches according to what the current page exposes. Two things under the developer's control steer that choice: the prompt, and the results returned by the executor (the application code that runs each call).